**What breaks when a file in the Claude Files API passes its expiry time?**

Two things stop working once a file reaches `expires_at`, the timestamp that results from setting `expires_in_seconds` at upload.

First, its content is no longer available for download: `GET /v1/files/{file_id}/content` answers with a 404 error. Second, any Messages request that references the expired file fails, and the failure happens before inference, so the model doesn't run on that request.

If a job that used to work starts failing on a particular `file_id`, retrieve the file's metadata and compare `expires_at` with the current time. The metadata stays readable for up to 30 days after expiration.